**Date of the MCP Registry Working Group charter**

The charter of the MCP Registry Working Group sets out the mission, scope, leadership, decision rights and success criteria of the group that builds and maintains the official MCP Registry, an open catalog and API for publicly available Model Context Protocol (MCP) servers. Its initial version was dated 2026-04-08. That date is the earliest entry in the charter's changelog, where it was recorded as "Initial charter".